**How to send less context in Claude Code**

Context is the material that Claude Code sends to the model in a session. These steps follow three topics of Anthropic's webinar "Maximizing Value from Claude Code", arranged by the point in a session that each one affects.

**1. Clean up the startup context.**

CLAUDE.md and MCP servers add to every turn of a session, and some of that startup context can go unused. Run this command to see what they add:

```
/context
```

Then cut whatever doesn't belong. Anthropic describes this as a ten-minute cleanup that pays off in every session afterward.

**2. Keep output from piling up during the work.**

The webinar gives two recommendations for lean context. Quiet the commands that are noisy. For a job that produces a lot of output, hand it to a subagent, so that only the answer comes back to the session.

**3. Stop re-sending finished tasks.**

Long sessions carry a cost of their own when completed work keeps being sent again. Three commands address it:

```
/clear
/compact
/rewind
```

The webinar teaches when to use each of these, and its stated goal is that a user is never paying to re-send a finished task.

Step 1 is a cleanup whose benefit carries into later sessions. Steps 2 and 3 are habits that apply while a session is running.